**Should I move my settings into the new release or copy them?**

*Question:* I like tidy servers. When upgrading self-hosted Claude Managed Agents, I was going to move my config files into the new release's folder and delete the previous archive right away. Okay?

*Answer:* Copy the settings, and delete nothing yet. The preparation step has you extract the new release and give it a copy of your existing settings, so the originals stay where they are. Three things must survive for a rollback: the old archive, the old images and the old settings. Timing matters too. Do the extracting and copying before the maintenance window (the planned period when the server is unavailable while releases are switched). The advice is the same for Kubernetes and Docker Compose deployments.